**I'm new to this and trying to picture when I'd actually use the Cognito Forms plugin in Claude. What kinds of everyday jobs is it meant for?**

The Cognito Forms listing in the Claude marketplace gives three example uses: setting up a new intake form, checking on pending applications, and retrieving a signed document. They line up with what the listing says the plugin can do. A new intake form comes from describing the form you need and building it. Checking pending applications means querying submissions. Retrieving a signed document is a case of pulling files and documents. The listing says that in each of these cases "your form data is right there when you need it."